A library-catalog assistant has a tool described only as "Search books." Its developer wants Claude's scripts to sort and count the results by field, but nothing tells Claude what the tool returns.

The fix is a fuller description. In programmatic tool calling on the Claude API, Claude writes code that calls the tool inside a code execution container (version `code_execution_20260120` or later), and the code receives the result as a string. If the description says that the tool returns JSON, Claude attempts to deserialize and process it in code. More detail about the output schema helps Claude handle the response better. For her `claude-opus-5-6` app she writes:

```json
{
  "name": "search_books",
  "description": "Search the catalog. Returns a JSON list of objects with title (string), year (integer) and loans (integer).",
  "input_schema": {
    "type": "object",
    "properties": { "query": { "type": "string" } },
    "required": ["query"]
  },
  "allowed_callers": ["code_execution_20260120"]
}
```